Anthropic's Code Modernization Playbook illustrates integration modernization with a sample scenario about a logistics company. In the scenario, the company uses Claude Code to transform its FTP-based partner integration system into a modern REST API platform. The legacy system is written in Bash and the new API design in TypeScript. The playbook quotes one example of the prompts the company used: "Convert this FTP-based file exchange protocol to a REST API design that supports real-time updates."